**`client.beta.organization.externalKeys` in the Anthropic TypeScript SDK**

`client.beta.organization.externalKeys` is the beta namespace for an organization's external keys. `create` sends POST /v1/organizations/external_keys, `retrieve` sends GET /v1/organizations/external_keys/{external_key_id}, and `update` sends POST /v1/organizations/external_keys/{external_key_id}; all three return a `BetaExternalKey`. `list` sends GET /v1/organizations/external_keys and returns a `BetaExternalKeysPageCursor`. Where `{ ...params }` appears, it stands for the request parameters object.

```ts
client.beta.organization.externalKeys.create({ ...params }) // -> BetaExternalKey
client.beta.organization.externalKeys.retrieve(externalKeyID) // -> BetaExternalKey
client.beta.organization.externalKeys.update(externalKeyID, { ...params }) // -> BetaExternalKey
client.beta.organization.externalKeys.list({ ...params }) // -> BetaExternalKeysPageCursor
```